Transliteration, the writing of one language in the characters of another script, is something to avoid when submitting multilingual text to Claude. Optimal results come from text in its native script. Japanese input, for example, should be sent in Japanese characters and not spelled out in Latin letters. Claude processes input in most world languages that use standard Unicode characters.